The 5-minute default duration of Claude prompt caching is the one to use, on any Claude model, when turns arrive seconds apart. Its writes cost 1.25x the input price instead of the 2x charged by the 1-hour duration, and requests that close together arrive well before it expires. In Anthropic's tests with no pauses, the default came out about 19% cheaper than the 1-hour setting on Claude Sonnet 5.5 and about 15% to 18% cheaper on Claude Opus 5.5.